# How to bring Claude Enterprise activity into Zscaler

Zscaler is one of the security platforms, alongside Willow, WithWings, Wiz, Zenity and many others, that has integrated with the Claude Compliance API so that teams can watch Claude activity from their existing tools. Its integration centers on data protection. These steps apply to Claude Enterprise organizations.

1. **Enable the Compliance API.** Ask the organization's Primary Owner to turn it on under Organization settings > API. Nobody else can do this: Owners see the page but not the Compliance API toggle.
2. **Create an access key.** On the same page, click "+Create key" under Keys. The Primary Owner can create a key that covers every linked organization, while an Owner's key is limited to that Owner's own organization.
3. **Connect Zscaler.** Follow the Zscaler setup guide to link the Claude instance to the platform.

## What the integration provides

After the connection is made, Zscaler gives the team deep visibility and granular control over each Claude prompt written by an enterprise user. Administrators can use Zscaler Data Security and DLP (data loss prevention) workflows to analyze in detail the organizational data and activity logs extracted from Claude. That analysis strengthens a data protection program and allows faster enforcement actions to stop data loss across multiple exfiltration channels, the routes by which data can leave an organization.

## A limit for Claude Platform customers

Claude Platform customers can use the Compliance API too, but it gives them activity feed events only. Conversation content, meaning prompts and model responses, is not available through the Compliance API for Claude Platform.